**Do I have to repackage a downloaded plugin archive before uploading it again?**

*I figured the Claude Enterprise export gets rewritten or filtered by the scanner, so it wouldn't be valid as an upload.*

Nothing is rewritten. The Plugins API serves a version's archive from `GET /v1/organizations/plugins/{plugin_id}/versions/{version}/content` exactly as it was stored. The content-scan result doesn't gate the download either, so an admin can inspect versions that are withheld from members.

Uploading the same file unchanged as a new version works under two conditions. The plugin must be organization-owned and sit in a `manual` marketplace, and the archive must meet the upload requirements currently in force. Downloading takes an Enterprise Admin API key with `read:plugins`, and creating the version takes `write:plugins`.